A startup founder, Dele, needs GDP growth and inflation figures for four quarters to set beside his company's results. His usual routine is to search FRED, the economic data site, find each series, and jot the values down on a notepad.

Claude Cowork can fetch them with the Claude in Chrome connector, which is how Claude connects to websites. Dele includes a line like this in his prompt:

```
Using Claude in Chrome to open FRED in my browser and grab GDP growth and inflation for the same quarters.
```

Claude opens FRED in a new browser tab and pulls the indicators, such as GDP growth and inflation (CPI), directly from the site. It then combines them with the rest of the task's data in one deliverable. Dele checks that the FRED values line up with the quarters he asked for before he uses them.